A trip-planning assistant needs its third message understood in light of the first two. With the Claude API in TypeScript, that means sending the user's opening statement, the assistant's earlier reply and the new question together, in order, since the API is stateless (message threads aside). The array holding those turns gets its type annotation from the SDK: `Anthropic.MessageParam[]`.

```typescript
const messages: Anthropic.MessageParam[] = [
  { role: "user", content: "I'm going to Lisbon in May." },
  { role: "assistant", content: "Lisbon in May sounds lovely." },
  { role: "user", content: "Which city did I mention?" },
];

const response = await client.messages.create({
  model: "claude-opus-5-6",
  max_tokens: 16000,
  messages: messages,
});
```